The `effort` parameter, which controls how deeply the model thinks, defaults to `high` on Claude Fable 5.2 and to `medium` on Claude Opus 5.5. A request that omits `effort` therefore runs one level higher after migrating. It still succeeds, and the shift appears only as different cost, latency and results. Set `effort` explicitly, then re-run the effort sweep on your own evals.